The `instructions` field is something a Model Context Protocol (MCP) server can return in its `server/discover` result under protocol version 2026-07-28. It tells the model how to use the server as a whole, for example the order in which to call the server's tools. The AI application can add the instructions to the model's context. There is no guarantee that the model sees or follows them, so permissions and limits must be enforced in the server's code.

```json
{
  "instructions": "Call searchFlights and searchHotels before bookVacation. Search results expire after 10 minutes."
}
```